**The `memory` item in List Memories (Amazon Bedrock)**

A `memory` item describes one memory in the `data` array of List Memories, in the Claude API beta on Amazon Bedrock. The example item below carries three IDs, a path, timestamps, a content hash and size, and a `content` field that is `null` in the default view.

```json
{
  "id": "mem_011CZkZ9X2dpNyB6YbtxvB6e",
  "content_sha256": "ba7936d94c84d948a2232088f78228f175df6a8353b2d5bc9228eee5794a0024",
  "content_size_bytes": 28,
  "created_at": "2026-03-15T10:00:00Z",
  "memory_store_id": "memstore_01Wf3kQ8tZxB2mVr7HcJ4aNd",
  "memory_version_id": "memver_011CZkZBJq5dWxk9fVLNcPht",
  "path": "/preferences/formatting.md",
  "type": "memory",
  "updated_at": "2026-03-15T10:00:00Z",
  "content": null
}
```